The `display` field of `ThinkingConfig`, the Python Agent SDK type that controls extended thinking, selects whether thinking text is returned `"summarized"` or `"omitted"`. On Claude Opus 4.7 and later, the API default is `"omitted"`. An app that wants thinking content in `ThinkingBlock` outputs on those models therefore has to set `display` to `"summarized"` itself.

```python
from claude_agent_sdk import ClaudeAgentOptions

options = ClaudeAgentOptions(
    thinking={"type": "adaptive", "display": "summarized"}
)
```